# Worked Example: One Question Through a Two-Chunk RAG System

Claude Academy's course on Claude with Amazon Bedrock traces retrieval-augmented generation (RAG) with a deliberately tiny example.

**Chunk the document.** The source is first broken into manageable chunks. Here there are two:

- Medical Research: "This year saw significant strides in our understanding of XDR-47, a 'bug' we have not seen before."
- Software Engineering: "This division dedicated significant effort to studying various infection vectors in our distributed systems"

**Embed each chunk.** An embedding model turns each chunk into numbers. The example uses an imaginary model that always returns two: how much the text concerns medicine, then how much it concerns software engineering. The medical chunk gets [0.97, 0.34], with some software score because of the word "bug". The software chunk gets [0.30, 0.97], since "infection vectors" sounds medical.

**Normalize.** Each vector is scaled to a magnitude of 1.0 before storage, a step the embedding API typically performs automatically.

| Chunk | Raw | Normalized |
|---|---|---|
| Medical Research | [0.97, 0.34] | [0.944, 0.331] |
| Software Engineering | [0.30, 0.97] | [0.295, 0.955] |

Both normalized points sit exactly on the edge of a unit circle.

**Embed the question.** A user writes: "I'm curious about the company. In particular, what did the software engineering dept do this year?" The same embedding model produces [0.1, 0.89], which normalizes to [0.112, 0.993].

**Search.** The vector database holding the chunk embeddings is asked for the one closest to the query. Measured by cosine similarity, where values near 1 mean very similar, the question scores 0.983 against the software chunk and only 0.398 against the medical chunk. The database returns the software engineering chunk, ready to go into a prompt for Claude.